**`/stop` in the peek panel**

`/stop`, sent as the entire reply from the peek panel in Claude Code's agent view (`claude agents`, research preview), stops the background session at once. The text isn't delivered to the session, and it makes no difference whether the session is working or waiting on you. The reply must be exactly `/stop`. Shell jobs are the exception: for those rows, every reply, `/stop` included, goes to the command's terminal as typed input.